Twelve tools are available to Claude for working with Internet Computer (ICP) apps through one marketplace integration. Four have names that begin with `get_`: `get_app_principal`, `get_canister_api_doc`, `get_canister_candid` and `get_canister_oql_schema`. Three begin with `icp_`: `icp_deploy`, `icp_deploy_upload` and `icp_oql_guide`. Two start with `canister_`, namely `canister_query` and `canister_update_call`. The remaining three are `candid_syntax_guide`, `list_app_accounts` and `open_app`. Together they form the tool set of ICP MCP, listed on the Claude marketplace as Internet Computer.